**Q: Which type says who wrote a memory version in Managed Agents on Bedrock?**

That is `BetaManagedAgentsBedrockMemoryActor`, in the beta Managed Agents API on Amazon Bedrock. It records the writer of a memory version, and it is a union type, meaning a value takes one of several possible shapes. The API reference writes it as:

```
BetaManagedAgentsBedrockMemoryActor = BetaManagedAgentsBedrockSessionActor or BetaManagedAgentsPersonActor or BetaManagedAgentsRoleActor or 2 more
```

Three members are named in that signature: `BetaManagedAgentsBedrockSessionActor`, `BetaManagedAgentsPersonActor` and `BetaManagedAgentsRoleActor`. Two more types complete the union, for five in total, so code that handles only the three named members does not cover every case.